Drafting sales outreach with a skill built from top performers' best work improves quality as much as it saves time, in Anthropic's assessment of one company's practice. Anthropic's article "Building an AI-native revenue organization," dated September 15, 2026, said that business development representatives (BDRs) worked this way at a company where 88% of about 1,500 employees used Claude every week. The company was Cyera.